**Retrieve local session messages (Claude Compliance API)**

"Retrieve local session messages" is a Claude Compliance API endpoint that reads the transcript of one local session. By default the transcript is ordered oldest-first, so the earliest messages come at the start.

```
GET /v1/compliance/apps/sessions/local/{local_session_id}/messages
```

The `local_session_id` path parameter selects the session. Without the trailing `/messages` segment, the path belongs to a different endpoint, which retrieves the local session itself.